A compact `<frontend_aesthetics>` block tells Claude Opus 4.8 which generic "AI slop" patterns to avoid and what to use in their place. It works well alongside the two techniques for design variety, which are specifying a concrete alternative design and having the model propose options before building.

```text
<frontend_aesthetics>
NEVER use generic AI-generated aesthetics like overused font families (Inter, Roboto, Arial, system fonts), cliched color schemes (particularly purple gradients on white or dark backgrounds), predictable layouts and component patterns, and cookie-cutter design that lacks context-specific character. Use unique fonts, cohesive colors and themes, and animations for effects and micro-interactions.
</frontend_aesthetics>
```